Project settings in the Canopy build plan (`prompts/canopy/BUILD_PLAN.md`, in Anthropic's archived repository anthropics/riv2025-long-horizon-coding-agent-demo) cover general settings, issue types, workflow settings, labels, components and custom fields for each project in the JIRA-like app. The project key cannot be edited after creation. Workflow settings include board column configuration, status mapping and transitions, meaning which status can go to which. Deleting a label or a custom field shows an impact warning. Custom issue types and workflow auto-assign rules are both marked as future features.